**Q: I'm about to start my first long-running agent and I'm itching to write code. What did the Outtake team do before building theirs?**

They did the job by hand. Before building any part of the Recon Agent, Outtake's cyber investigator on Claude, the engineers ran real cyber investigations themselves and pulled domain expertise from customers and design partners. Anthropic's July 2026 article says the goal was to define what "good" looks like: what evidence matters, how to organize it, and what separated an actionable conclusion from a guess. That standard became their fixed reference point at every later stage.

Jack Hayford, engineering lead for Outtake's agent platform, said: "The most important thing about building long running agents is that you really have to understand what does good look like?"